**Freshness and sharing of MCP skill results**

How fresh a skill result is and how it may be shared are reported in every list or get result from a Model Context Protocol (MCP) server that supports the Skills extension. A client should not treat this information as a check on content, because it offers no integrity guarantee. Example values are `"ttlMs": 300000` and `"cacheScope": "public"`. Results of `skills/list` and `skills/get` MUST carry these cache fields, `ttlMs` and `cacheScope`, along with `resultType: "complete"`.